After upgrading a recipe-scaling app from Opus 4.8 to Claude Opus 5, a developer finds that Claude now reasons before answering, although her TypeScript request has no `thinking` field and never had one.

The meaning of the missing field changed between models. In the Claude API, leaving out `thinking` on Opus 4.8 and Opus 4.7 meant no thinking. On Claude Opus 5, thinking is on by default: omitting the field runs adaptive thinking, exactly as if the request contained this:

```typescript
thinking: { type: "adaptive" },
```

If she wants the reasoning, nothing needs to be added. To return to no thinking on Claude Opus 5, she has to say so with `thinking: { type: "disabled" }`, which that model accepts only when `output_config.effort` is `high` or lower.